Code that runs tools for Claude through the Messages API has to be ready for several tool calls in one response and must answer each of them with a result. A project's status, the weather at a site and the state of a permit are independent lookups, so Claude can ask for all three together. That case was demonstrated in September 2026 with Claude Sonnet 5 (`claude-sonnet-5`); newer models may give different results. Requesting independent tools together is what Claude does by default, and it is called parallel tool calling.